**Q: I heard that enabling "Require SSO for Claude" deletes the personal accounts of anyone we don't put in our SSO app. True?**

No, nothing gets deleted, but those people do lose access. When "Require SSO for Claude" is enabled for a Claude organization, users who have existing Free, Pro, Team, Max or Ultra accounts on your verified domain and who aren't added to the single sign-on (SSO) application can't reach those accounts. The accounts still exist, yet their owners are unable to log in via SSO. With the setting off, the same users could keep signing in with "Continue with email." Before you enforce SSO, tell the affected employees to save or export their conversation history.